**Avoiding `reportUnusedFunction` on shared helpers in the Anthropic Python SDK**

Pyright's `reportUnusedFunction` fires on an underscore-prefixed helper in a private file when that helper is used from other modules. The extra underscore also adds nothing, since a file name beginning with `_` already says the file is private. For these reasons, functions, classes and constants in such files are named without a leading underscore, while TypeVars stay spelled `_T` in every case. The rule is written in CLAUDE.md, the guide for contributors to Anthropic's anthropic-sdk-python repository.